The Belvo MCP connector, which lets Claude use a person's own financial information, includes six fiscal tools. Each tool name begins with the prefix `fiscal_list_`, and four of the six continue with `tax_`. Belvo's listing in the Claude marketplace gives them in alphabetical order as follows:

```
fiscal_list_financial_statements
fiscal_list_invoices
fiscal_list_tax_compliance_status
fiscal_list_tax_retentions
fiscal_list_tax_returns
fiscal_list_tax_status
```